**Q: I leave Claude Code working while I'm away, and sometimes I come back to a turn that died with `No response from API`. Can I make it keep trying instead of quitting?**

Set the `CLAUDE_CODE_RETRY_WATCHDOG` environment variable. Normally, when a streaming request gets no response headers within the first-byte deadline, Claude Code aborts it, resends it if the retry budget allows, and ends the turn with `API Error: No response from API` once the retry misses its deadline as well. With the variable set, Claude Code keeps retrying that request instead of ending the turn. The retries still run under a retry budget. Outside fast mode, the watchdog also stops retrying on certain responses, such as a `429` for a usage-credit spend limit (v2.1.239 or later).